**How far down does the Zoom Windows Meeting SDK's tree of services and helpers go, and what's at the bottom?**

The maximum depth is 4, and two paths reach it. Both end in a helper for bulk work. The first starts at the meeting service and is used for bulk breakout room creation: `IMeetingService` → `IMeetingBOController` → `IBOCreator` → `IBatchCreateBOHelper`. The second starts at the authentication service and is used for bulk contact operations: `IAuthService` → `INotificationServiceHelper` → `IPresenceHelper` → `IBatchRequestContactHelper`. These are the deepest paths listed in the singleton-hierarchy guide of the Zoom plugin, which is kept in Anthropic's knowledge-work-plugins repository.